**Briefing for Enterprise admins: Claude Code auto mode**

*What it is.* Auto mode replaces per-action approval with an automated check. In Anthropic's October 22, 2026 description, safe actions go ahead and risky ones are blocked while Claude looks for another route.

*Status on enterprise and cloud platforms.* When Anthropic announced the new default on August 7, 2026, auto mode remained opt-in on Claude Enterprise, the Claude API, Claude Platform on AWS, Amazon Bedrock, Google Cloud's Agent Platform, and Microsoft Foundry. The stated reason was to give admins time to review the change. Anthropic planned to work with its cloud partners over the coming month to make it the default across those platforms and to stop charging for the classifier's token overhead. Enterprise admins who did not want to wait could make it the Claude Code default through managed settings.

*Notice.* The October 22 update announced a rollout the following week for new sessions in most Claude apps on Pro, Max, and Team plans, and said Enterprise admins would receive an email before auto mode became their organizations' default.

*Safety evidence cited.* Anthropic said it spent several months testing whether auto mode was as safe as or safer than an average user clicking through prompts. Its methods were internal red-teaming, third-party red-teaming and prompt-injection evaluations, a controlled study with 1,053 paid testers, and analysis of real production sessions. It reported that auto mode matched or outperformed manual review on every measure tested. That data is specific to Claude Code.

*Productivity evidence cited.* According to Anthropic in August 2026, auto mode users among Teams & Enterprise adopters shipped about 25% more PRs (pull requests), and teams at Adobe, Nuro, Gusto, and Garner Health already ran it as their production default.